**Ruling out a rerun of a harmful call**

When an interrupted tool call must never execute again on a self-hosted Claude Managed Agents server, the session that holds it can be retired for good. First follow every step for stopping the sandbox and take a copy of the files, because the stack's next check can remove `/workspace` and might happen at once. If an administrator paused the agent and the server uses the built-in roles, an administrator has to perform the final action. That irreversible action is archiving the session.